**The name `wait` in `tools`**

The name `wait` doesn't by itself make a tool the wait tool. For async tools on the Claude API (on models that support them), the wait tool, which lets Claude wait for a slow call's result, is this entry:

```json
{ "type": "wait_20261101", "name": "wait", "max_wait_seconds": 600 }
```

A custom tool that happens to be called `wait` doesn't count as it, and one `tools` array can't contain both. Choose another name for the custom tool.